Section 6.2.4 (Preparation) of the NIH-FDA clinical trial protocol template, held in Anthropic's anthropics/healthcare repository as an asset of the clinical-trial-protocol skill, describes how the study intervention and control product are prepared, including any steps required of study staff and/or participants. Thawing, diluting, mixing and reconstitution instructions go there, as appropriate, or in a manual of procedures (MOP) or standard operating procedure (SOP). For devices, any relevant assembly or use instructions are included.